Whenever a long answer from Claude Code broke off with an error about the output token maximum, Connor pasted the partial text into a scratch file and asked for the whole thing again. He teaches a programming course and regularly requests a full set of example files at once.

That workaround is unnecessary. The error means the reply reached the largest number of output tokens the request allowed, and any text Claude wrote before the cutoff stays in the conversation. In an interactive Claude Code session, Connor asks for the rest with one word:

```text
continue
```

This applies when some text was written before the reply was cut off. To keep each reply under the limit in the first place, he can ask Claude for the output in smaller pieces, such as one file or one section per reply.